**Q: We log in at app.eu.amplitude.com. I figured the sign-in option in Claude Tag works for every region, so I was going to use it. Any reason not to?**

It doesn't cover your region. Signing in at `app.eu.amplitude.com` rather than `app.amplitude.com` means Amplitude hosts your organization's data in its EU data center, and **Sign in to Amplitude as Claude** connects to the MCP server for the US data center. Use the API key route, **Paste an API key**, for your Claude Tag Amplitude connector.

The general rule has two sides. Pick the API key route for EU-hosted data, or whenever Claude should be limited to read requests. Pick Amplitude sign-in when your data is in the US data center and Claude should also build or change content, for example creating a chart or updating a dashboard.